**One fix for leftover text, two shells**

A small game studio has a build engineer on Linux and a level designer on Windows. Both see text in the wrong place during Claude Code sessions, and both have taken to resizing the window every few minutes to clean it up.

They are using fullscreen rendering, Claude Code's research preview mode that normally sends only incremental screen updates. The environment variable `CLAUDE_CODE_ALT_SCREEN_FULL_REPAINT=1` changes that: Claude Code repaints every cell on every frame, which fixes stale or misplaced text.

The build engineer uses the form for macOS or Linux:

```bash
CLAUDE_CODE_ALT_SCREEN_FULL_REPAINT=1 claude
```

The designer sets the variable in Windows PowerShell and then starts Claude Code:

```powershell
$env:CLAUDE_CODE_ALT_SCREEN_FULL_REPAINT = "1"
claude
```